**The `tool_use` stop reason as a gate**

`tool_use` is the only `stop_reason` value on which a Claude API client should execute tools that stream with `eager_input_streaming` (unbuffered input). Every other value means the response may have ended in the middle of a `tool_use` block. Since truncated input usually still parses into a valid partial object, the parser will rarely complain, and this comparison is what detects the cutoff.

```python
message = stream.get_final_message()
if message.stop_reason == "tool_use":
    ...  # validate the input, then run the tool
```